**Building a secrets inventory. Can I label everything that starts with `sk-ant-api01-` as a Compliance Access Key?**

Not safely. The prefix `sk-ant-api01-` tells you the key is an Enterprise Admin API key, which holds whichever scopes were selected when it was created. "Compliance Access Key" is a second name that applies when all of the key's scopes are Claude Compliance API scopes, such as `read:compliance_activities` or `read:compliance_user_data`.

For the inventory, record the type as Enterprise Admin API key from the prefix, then look at the scopes before adding the narrower label. The **Scopes** column in the **Keys** section of claude.ai's API settings page (**API** under **Organization settings**) lists them. Don't confuse these with `sk-ant-admin01-` keys, which are Console Admin API keys.